Before handing over to a new IT contractor, a coworking-space operator wants its Slack workspace stripped of the custom instructions and model choice that the outgoing developer gave Claude. Deleting the Terraform block won't achieve that, because a destroyed Claude Tag workspace resource keeps its settings.

The order that works is to clear first and destroy second. On the `anthropic_beta_claude_tag_slack_workspace` resource, apply:

```hcl
settings = {}
```

This clears `enabled`, `instructions`, `model`, `environment_id` and `guest_policy`, and the stored values can't be recovered. Destroy the resource afterward.

Two warnings come with the clearing apply. Because `enabled` is among the cleared settings, Claude can be turned on or off across the whole workspace. The apply also fails with `runner_pool_restricted` when the workspace stores a restricted runner pool. The Claude Tag API is in beta and available only to Claude Enterprise organizations.